**Q: One of my MCP server's operations is slow, and I'd love to show people it hasn't hung. Can the server say anything before the final answer is ready?**

It can. In the Request and Response pattern of the Model Context Protocol (MCP) specification, revision 2026-07-28, the client sends a request and the server answers with a result or an error. While the request is in flight, the server MAY send notifications scoped to it, such as `notifications/progress` and `notifications/message`. The order looks like this:

```text
Client -> Server: request
Server -> Client: notifications/progress (optional)
Server -> Client: response
```

Because the rule is a MAY, these notifications are optional. A server is free to send only the response, so a client shouldn't count on receiving progress updates.